# Decision guide: which path variable should a Claude Code plugin use?

The author of a Claude Code plugin can't know where the plugin will end up on a user's machine, so fixed paths are the wrong tool. Claude Code provides three variables to use in their place. Choose by asking what the path points to.

**A file that ships with the plugin.** Use `${CLAUDE_PLUGIN_ROOT}`, the plugin's install directory. A bundled server script, for instance, is referenced as `${CLAUDE_PLUGIN_ROOT}/server.js`. Don't write state there: every version of the plugin gets a separate cache directory, so this path is different after an update.

**Something that must outlast an update.** Use `${CLAUDE_PLUGIN_DATA}`. It is intended for `node_modules`, virtual environments, and caches. The variable resolves to `~/.claude/plugins/data/<id>/`, where `<id>` is derived from the plugin identifier, and the directory is created the first time it's referenced.

**The user's project.** Use `${CLAUDE_PROJECT_DIR}`, which is usually the directory in which the session started.

| Need | Variable |
| :- | :- |
| Read or run bundled files | `${CLAUDE_PLUGIN_ROOT}` |
| Keep dependencies or caches across updates | `${CLAUDE_PLUGIN_DATA}` |
| Reach the session's starting directory (usually) | `${CLAUDE_PROJECT_DIR}` |

**If the plugin runs on Windows.** Most substituted paths come out with forward slashes, as in `C:/Users/you/...`. Two cases are exceptions and retain native backslashes: an exec-form hook, and a hook that runs through PowerShell. PowerShell is the default shell on Windows when Git Bash isn't installed, so the second case can arise from the user's setup.